**Q: My setup script installs the Claude Code CLI first and then the Python Agent SDK, because I assumed the SDK won't run without it. Is that step still needed?**

No. The Claude Agent SDK for Python package (`claude-agent-sdk`) bundles the Claude Code CLI and uses that bundled copy by default, so no separate installation is required.

A separate CLI is only for when you prefer a system-wide installation or a specific version. In that case you can install Claude Code on its own:

```bash
curl -fsSL https://claude.ai/install.sh | bash
```

You can also specify a custom path to the CLI with the `cli_path` option:

```python
from claude_agent_sdk import ClaudeAgentOptions

options = ClaudeAgentOptions(cli_path="/path/to/claude")
```

If you have no such preference, drop the extra step from your script and keep only `pip install claude-agent-sdk`.